Before a retailer reports, a portfolio manager wants to see whether profit per share has kept pace with sales over two years and whether margins are widening. The report template in S&P Global's earnings-preview-beta skill gives him two charts for this.

The Revenue & EPS chart combines bars and a line across 8 quarters. Quarterly revenue appears as bars against the left y-axis, and diluted earnings per share (EPS) runs as a line against the right y-axis, with labels such as "Q1 FY24". The margin trend chart has two lines, gross margin % and operating margin %, and its y-axis shows percentages to 1 decimal place. The template's helper functions draw both:

```js
function createRevEpsChart(canvasId, labels, revenueData, epsData, revLabel)
function createMarginChart(canvasId, labels, grossMargins, opMargins)
```